`injection_location` on a Managed Agents vault credential decides where a placeholder gets replaced by the real key. In the road trip planner quickstart (anthropics/claude-quickstarts), turning `header` off for the National Park Service (NPS) credential leaves the placeholder unsubstituted. The next NPS call carries it literally, and NPS, which accepts its key only in a header, rejects it with a 4xx. Restoring the documented location heals it:

```bash
ant beta:vaults:credentials update \
  --vault-id "$vault" \
  --credential-id "$nps" \
  --auth '{type: environment_variable, injection_location: {header: true, body: false}}'
```

Here `$vault` and `$nps` are the vault and credential IDs. The flip also works on `WINDY_API_KEY` with the booleans inverted, because Windy documents only body auth.